**I'm new to all this. If I add the Cloudinary Asset Management server to Claude, what does it give me for seeing what I have and finding things?**

The Cloudinary Asset Management MCP Server, as listed in the Claude marketplace, has four listing tools and three search tools. For listing, it provides `list-images`, `list-videos`, `list-files` and `list-tags`, so images, videos, files and tags each have their own tool. For searching, it provides `search-assets`, `visual-search-assets` and `search-folders`. Two of the search tools are named for assets, one of them marked as visual search, and the third is named for folders. Together these seven are part of the 23 tools that the marketplace listing names.